`presence` is one of three assertion axes, alongside `temporality` and `experiencer`, that the clinical-note-extract skill in Anthropic's anthropics/healthcare repository uses to describe a clinical finding. It takes one of three values: `present`, `absent` or `possible`, with `present` as the default. Negation moves it to `absent`, as in "denies", "no evidence of" or "afebrile". Hedging moves it to `possible`, as in "possible", "cannot exclude", "?" or "borderline".